Three rewrites in, a real estate agent is still stuck. Claude Opus 5.6 stopped a response over a flagged image in a long chat about listing materials, and each time he edits his latest message and retries, he is blocked again.

The repeated block comes from Claude's automated checks on images, which stop a response and tell the user when an image is flagged. They apply to Claude Opus 5.6 and Claude Sonnet 5.6 on individual and Team plans.

When a retry is blocked again, an earlier image in the conversation may be the cause, so rewording the newest message may not help. He should try starting a new chat without that earlier image. The checks can make mistakes, so a flag doesn't always mean he did anything wrong, and "Send feedback" helps Anthropic improve them.